Unified Claude is the Claude Enterprise experience that brings chat and Cowork together. Users no longer pick between the two before starting. They ask in one place, and Claude decides whether the request calls for a quick answer or a bigger task, moving into a bigger task only when the work needs it. It isn't yet available for organizations using zero data retention for Claude Code, the HIPAA-ready configuration, or customer-managed encryption keys.